**Zoom plugin: documentation and metadata changes**

The Zoom plugin is a partner-built Claude plugin in the GitHub repository anthropics/knowledge-work-plugins that helps plan, build and debug Zoom integrations. Three documentation and metadata changes are recorded in the "Unreleased" part of its changelog. Claude-facing installation and connector documentation was added. Metadata for the plugin's skills, the `SKILL.md`-based workflows under `skills/`, was tightened. Maintainer-facing wording was reduced in the docs meant for users.